**Keeping a tool out of the initial system prompt**

A custom tool in the Claude beta Messages API can be left out of the initial system prompt and loaded later. Loading happens only once tool search returns the tool through a `tool_reference` block (`BetaToolReferenceBlock`), which identifies it by a `tool_name` with a minimum length of 1 and a maximum length of 256.

```json
{"type": "tool_reference", "tool_name": "list_items"}
```

The option that produces this behavior is set on the tool definition itself as `"defer_loading": true`.